Rosa manages a community sports league and has a rough idea for an app, but she keeps listing features before deciding who would use them. An ordering that addresses this appears in the phase 1 prompt of "How We Claude Code", a workshop in Anthropic's anthropics/cwc-workshops repository on GitHub.

That prompt, written for a bill-splitting app, asks Claude to work in two steps. The first is a joint brainstorm about users: "help me brainstorm with me on who the audience is". The second follows only afterward: "and then interview me in-depth using the AskUserQuestion tool about what to build". The question of who the app serves therefore comes up before the detailed questions about what it should contain.

To borrow the pattern, Rosa can replace the bill-splitting idea with her own and keep both steps in the same order: audience brainstorm first, in-depth interview second.